`egress.clusterCIDRs` is a list in `cma-values.yaml`, the values file of the `cma-sandboxes` Helm chart for self-hosted Claude Managed Agents on Kubernetes. When `egress.mode` is `publicInternet`, it names cluster addresses that sandbox pods must not reach. The chart already blocks `10.0.0.0/8`, `172.16.0.0/12`, `192.168.0.0/16`, and `100.64.0.0/10`. Add the cluster's API endpoint, which usually has a public address, plus any pod, service, or node range that falls outside those four.

```yaml
egress:
  mode: publicInternet
  clusterCIDRs:
    - 203.0.113.10/32   # the cluster's API endpoint
```